**Keeping page text from being read as a command**

A computer use agent reads emails, web pages and application interfaces while it works, and none of that text comes from the user. To keep the model from obeying it, a developer can write the system prompt so that user instructions and task content are plainly separated, with a reminder that the latter carries no instructions to follow. Anthropic's May 13, 2026 best-practices article for computer and browser use with Claude recommends this under the rule of treating all web content as untrusted.